Amara designs a sales chart that appears inside chat conversations. It should match the surrounding colors, fit the available space, and expand when someone wants a closer look.

For an MCP app widget, the component a host renders in an iframe, the `build-mcp-app` skill points to the `App` class from `@modelcontextprotocol/ext-apps`. `app.getHostContext()` and `app.onhostcontextchanged` carry information from host to widget: the theme, host CSS variables, `containerDimensions`, `displayMode` and `deviceCapabilities`. Amara takes her colors from the theme and CSS variables and sizes the chart from `containerDimensions`. Going the other way, `app.requestDisplayMode({mode})` asks the host for one of three display modes: `inline`, `pip` or `fullscreen`. Her expand button sends this request:

```js
app.requestDisplayMode({ mode: "fullscreen" });
```